**Q: I only want the GitHub App for Claude Code, without any Actions workflow. I believe `/install-github-app` lets me skip that part. Does it?**

It does, as of Claude Code 2.1.187. That release improved `/install-github-app` so that GitHub Actions workflow setup is optional. You can install just the GitHub App and skip both the workflow step and the secret step. Run the command inside Claude Code:

```
/install-github-app
```

Because the workflow setup became optional rather than being removed, the command still offers it to anyone who wants the GitHub Actions workflow as well as the app.